# Design note: fallback models in an async tool application

**Context.** Our service calls the Claude Messages API with async tools. Requests include the wait tool (the tool Claude calls to wait on running work), running results (a call is still in progress), and late results (results for earlier calls, sent in later requests). We also want a fallback model when a request is refused. Any request with one of those three elements is subject to the fallback rules below.

**Option 1: an explicit list in `fallbacks`.** Every listed model has to support async tools. A single model without support makes the request return a 400 error, so we would check each entry when we configure the list.

**Option 2: `fallbacks: "default"`.** The API passes over fallback models that lack async tool support. The consequence is that the refusal's category may be left with no fallback model, and in that case the refusal stands. Our code would still need a path for a refused request.

**Option 3: client-side fallback.** Choosing the second model in our own code doesn't lift the requirement. That model must support async tools as well.

**A second source of 400 errors.** Separately from the model choice, a request that holds a running result or a late result needs the wait tool to be available after its last message, or it returns a 400 error. When such a request fails with a 400, we check both the `fallbacks` entries and the wait tool's availability.

**Decision.** Use `fallbacks: "default"`, handle the standing refusal explicitly, and restrict any client-side retry to models that support async tools.